Standing instructions for Claude, such as "You are a helpful coding assistant. Always provide examples in Python.", make up a system prompt. In a Claude API call through the Anthropic Python SDK, they can be written as one string or as a list of text blocks, the latter able to carry `cache_control` for prompt caching. Both forms go in the top-level `system` parameter of `client.messages.create`.

```python
STABLE_SYSTEM = "You are a helpful coding assistant. Always provide examples in Python."
response = client.messages.create(
    model="claude-opus-5-6",
    max_tokens=16000,
    system=[{"type": "text", "text": STABLE_SYSTEM, "cache_control": {"type": "ephemeral"}}],
    messages=[{"role": "user", "content": "How do I read a JSON file?"}],
)
```